The Claude Mythos models work with async tools in Claude Managed Agents on two of the feature's three platforms. Claude Mythos 5.2, Claude Mythos 5.1, and Claude Mythos 5 are supported on the Claude API and on Claude Models on Google Cloud (Anthropic managed). None of them is among the supported models on Claude Platform on AWS. Async tools are a beta feature in which scripts wait for tool results, leaving the agent able to carry on the conversation.